To write a regression test for a university course-catalog adviser, a developer must decide what the token counts should look like when a student simply asks one more question.

The adviser uses the Messages API's prompt caching with `claude-opus-5-6` and four breakpoints, each a `"cache_control": {"type": "ephemeral"}` field: last tool, instructions, RAG documents (retrieved catalog pages) and final user message. For a subsequent request that only adds a new user message and moves the fourth breakpoint onto that message, the usage fields are as follows:

- `cache_read_input_tokens` counts all previously cached tokens, meaning tools, instructions, RAG documents and the previous conversation.
- `cache_creation_input_tokens` counts the new user message and the previous assistant turn, which form the new conversation segment being cached.
- `input_tokens` stays minimal, near 0, because it counts tokens after the final breakpoint.

With the default 5-minute cache, the test should send its follow-up within that lifetime.